**Routing by customer from the agent's credential**

A car-wash software vendor runs an MCP server that looks up supply levels per location owner. Its agents on self-hosted Claude Managed Agents authenticate with a workload authorization grant, and the developer plans to read the tenant ID in the grant to decide whose data to return and which manager asked.

Neither plan works. The grant identifies the agent, not a user. It carries the agent's ID, a tenant ID, and a workspace ID, and in the documented grant setup the tenant and workspace IDs are always `default`, so they can't distinguish one owner from another.

Besides the agent's ID, what can differ comes from the vault credential. The grant also carries any scope and any authorization server tenant (`aud_tenant`) set on a `wag` vault credential.